An event planner named Sofia rarely stays in one place. Mornings are spent at her home office computer, afternoons at venues with just her phone, and now and then she works through a web browser in a hotel business center. A friend suggested she try Claude Cowork, but Sofia assumed it would tie her to a single machine, so she has been putting it off.

Her assumption is mistaken, since Claude Cowork can be used on web, desktop, and mobile. Those three platforms line up with her week. Desktop covers the mornings at her own computer, mobile covers the venue visits, and web covers the times when a browser is what she has.

For reaching Claude in general, the interfaces are Chat at claude.ai, Claude Desktop, Claude for iOS, Claude for Android, and the Claude Console / API.